To spare a plant user from saving each new report page over the last one, two pages per site are published once to the Claude artifact store and then updated where they stand on each later run. One covers operations and the other covers quality. These are the live dashboards of Claude for Manufacturing, a plugin found in Anthropic's claude-plugins-official repository on GitHub.